**I set an instruction and an effort level with a system message halfway through a Claude conversation. After compaction, neither seems to be in force. Aren't system messages permanent?**

Mid-conversation ones aren't. These are `role: "system"` entries inside `messages`, and when they fall among the turns being compacted, the Claude API summarizes them along with everything else. From then on their text instructions and per-message effort levels no longer apply.

Tool changes made in such messages are different, since they can carry over: send the `inline-tools-2026-09-15` beta header on the compaction request and on every request that includes the block, and return the block unmodified. To restore your instruction or effort level, state it again in a `role: "system"` message directly after the new `user` message of your next request. Compaction is in beta under `compact-2026-09-04`.